**Q: I opened `claude.ai/admin-settings/claude-tag` and only see "Set up Claude Tag" with View setup guide and Go to chat buttons. Where's the actual setup?**

That page means the account you're signed in with can't run Claude Tag setup, and **View setup guide** only leads to the written guide. The fix depends on the account. On a personal account (Free, Pro, Max, or Ultra), start a Team or Enterprise plan first. In a Team or Enterprise organization, ask an Owner to run setup. Look for a workspace switcher on the page too. When one appears, your account also belongs to another Team or Enterprise organization, so switch to that organization and retry.